Unlock, switch, relock: that is the order for aiming a Claude Tag Terraform resource at a different Slack channel, one apply per step. Unlocking sets `deletion_protection = false`, together with `enabled = false` if Claude is on in the old channel. Switching writes the new IDs into `slack` and permanently removes the old channel. Relocking restores `deletion_protection = true` and gives `enabled` whatever value suits the new channel; until then, Claude is off there if the unlock step disabled it. This three-apply sequence is a channel replacement, part of the beta Claude Tag support for Claude Enterprise organizations.